Federal court dockets and state court dockets are both available to Claude through one marketplace plugin, Bloomberg Law. The plugin's listing on claude.com describes the material as "a market-leading collection of federal and state court dockets." The word "market-leading" is the claim of that listing. Claude reaches the collection through Bloomberg Law MCP, the connection that the plugin sets up.